Every morning a freelance web developer approves the same shell command in the agent app he wrote with the Python Agent SDK, and he wants an approval that lasts beyond today's run.

Where a permission change is applied is set by the `destination` field of `PermissionUpdate`. It accepts `"userSettings"`, `"projectSettings"`, `"localSettings"` or `"session"`, and defaults to `None`. Bash prompts can come with a suggested update whose destination is `localSettings`. Returning it from the `can_use_tool` permission callback writes the rule to `.claude/settings.local.json`, where it persists across sessions:

```python
async def can_use_tool(tool_name, input_data, context):
    keep = [s for s in context.suggestions if s.destination == "localSettings"]
    return PermissionResultAllow(updated_permissions=keep)
```

In a real app he would return this only after a person approves. When `context.auto_mode_unchecked` is `True` (Python Agent SDK 0.2.194 or later), Claude Code drops any `updated_permissions` he returns.